**Need the full curl for Message Batch results on Claude Platform on AWS.**

Call the regional `aws-external-anthropic` host and let curl sign the request with AWS SigV4:

```bash
curl https://aws-external-anthropic.$AWS_REGION.api.aws/v1/messages/batches/$MESSAGE_BATCH_ID/results \
    -H 'anthropic-version: 2026-10-21' \
    --aws-sigv4 "aws:amz:$AWS_REGION:aws-external-anthropic" \
    --user "$AWS_ACCESS_KEY_ID:$AWS_SECRET_ACCESS_KEY" \
    -H "x-amz-security-token: $AWS_SESSION_TOKEN" \
    -H "anthropic-workspace-id: $ANTHROPIC_AWS_WORKSPACE_ID"
```

`AWS_REGION` appears twice, once in the hostname and once in the signing string. Your access key ID and secret access key go in `--user`, the session token goes in the `x-amz-security-token` header, and the workspace ID goes in the `anthropic-workspace-id` header. `MESSAGE_BATCH_ID` is the ID of the batch. The results stream back as a `.jsonl` file with one request's result per line, in no guaranteed order, so match them by `custom_id`.